`agent-runtime` is the Git branch where generated code lives in Anthropic's archived riv2025-long-horizon-coding-agent-demo. The agent clones the base branch, `main`, checks out `agent-runtime` and commits its work there. A post-commit git hook automatically pushes each commit to the branch. That push triggers the GitHub Actions workflow `deploy-preview.yml`, and CloudFront, which serves the live preview, updates. The branch is not permanent storage, because this command wipes it:

```
make reset
```